Yuki directs a developer experience group and no longer writes much code. She has asked Claude coding questions in chat but has never gone further, and she wonders whether an introductory coding workshop is meant for someone in her role.

Anthropic's Claude Code Level 1 workshop, "From Ticket to Pull Request," includes her. Its intended audience covers software engineers, tech leads, engineering managers and directors across platform, product, infrastructure and developer experience. It is also aimed at engineers who ship in codebases they didn't write. And it is for people who are new to Claude Code, or who have only used Claude in chat for coding questions. Yuki fits both by role and by experience, and she could also recommend it to engineers on her team who inherited their code.